**How do I say which workspace I mean when listing sessions on Claude Platform on AWS? I don't see a place for it in the URL.**

The workspace is identified by a header. The URL for List Sessions on Claude Platform on AWS, `https://aws-external-anthropic.$AWS_REGION.api.aws/v1/sessions`, contains the region but no workspace. The curl request names the workspace like this:

```bash
-H "anthropic-workspace-id: $ANTHROPIC_AWS_WORKSPACE_ID"
```

Set the shell variable `ANTHROPIC_AWS_WORKSPACE_ID` to your workspace ID, and keep the double quotes so that the shell expands it. The header sits alongside the SigV4 signing options, the `x-amz-security-token` header, `anthropic-version: 2026-10-21`, and `anthropic-beta: managed-agents-2026-04-01`, the beta header for this Managed Agents endpoint.